**I figured Claude in Chrome would log in to my dashboard for me. Is that right?**

No, Claude can't sign in to a tool for you. When a site requires authentication, you log in once in your browser, and Claude in Chrome then works in the session you are already authenticated in. From there it can read, click and navigate the pages. So before asking Claude Cowork to pull numbers from a dashboard behind a login, or records from a CRM behind single sign-on, open the tool in Chrome and sign in yourself. Bear in mind that Claude sees what you see, which on the web includes anything you have access to.